**I've shipped plenty of React Native apps, and my next one is for enterprise staff who work out in the field. How does the Zoom Plugin for Claude picture a Video SDK app for that kind of use?**

That case is the "Enterprise field collaboration" scenario, the fourth of four in the React Native reference of the plugin's Video SDK skill. The users are called operators, and they join task sessions on mobile. On the implementation side, the reference says the app should use helper modules for two things: audio/video controls and remote assistance patterns. The Zoom Plugin is partner-built and lives under `partner-built/zoom-plugin` in the anthropics/knowledge-work-plugins GitHub repository.